Pressmaster, a startup that produces thought leadership content with Claude, cut content production time by 90% or more, according to Anthropic's case study on the company. Work that took one to three weeks in a traditional engagement was compressed into a 10-minute interview session. That session yields long-form pieces along with native content for multiple channels. Raoul Plickat, the CEO and co-founder, put the time saved at well over 90 percent.